**Forum answer: "Can I merge my batching hint and the user's follow-up into one system message?"**

*The question.* A developer runs a spreadsheet-cleanup agent on Claude Haiku 5.5 through the Messages API. After each tool round, the harness sends one system message that contains both a hint to batch tool calls and whatever the user typed in the meantime. The developer asks whether that is safe.

*The answer.* Split them. A notice from your application and the user's words should never be in the same block on Claude Haiku 5.5 or Claude Sonnet 5.5.

The user's words need the more careful placement. Both models are trained to resist prompt injection through tool results, and they might regard a system message that comes right after a tool result as untrusted text and ignore it. Put the follow-up in a `text` block after the last `tool_result`, inside the same `user` message.

Your hint is a notice, so it belongs in a system message after that `user` message. It can be turn-scoped, which means `clear_at` is `"next_user_message"` and the model receives the text only until a later user message exists. That option is in beta and requires the `mid-conversation-system-clear-at-2026-08-21` header. The end of your array then looks like this:

```json
[
  {
    "role": "user",
    "content": [
      { "type": "tool_result", "tool_use_id": "toolu_07", "content": "214 rows loaded" },
      { "type": "text", "text": "Skip the archived tabs, please." }
    ]
  },
  {
    "role": "system",
    "clear_at": "next_user_message",
    "content": "First privately list what you need next; then request every item that doesn't depend on another's result in this one response."
  }
]
```

That wording encourages batching of independent tool calls. If you move to Claude Sonnet 5.5, send it less often, since that model might ignore a reminder that follows every tool result.